A language-practice app keeps each learner's ongoing conversation with Claude in a Claude API message thread. After one message is declined, the developer's code keeps posting new messages to the same place, and she wants to know how the conversation is supposed to carry on.

For message threads, the rule after a refusal, a response with `stop_reason: "refusal"`, is to start another thread. An app that manages threads by hand checks `stop_reason` on each response and opens a new thread when it finds that value. An app that uses the SDK's thread helper can skip this work, since the helper starts the new thread automatically.

One case falls outside the rule: a declined summary, where safeguards refuse the call that writes a compaction summary of the conversation. Her code should not treat that case as an ordinary declined message.